Kenji staffs the help desk at an insurance broker whose Claude Desktop setup copies in people's earlier sessions automatically. Users ask him why some old conversations pick up right away and others stop to ask a question.

The behavior comes from `claudeAiImport.automatic3pImport`, a setting for third-party (3P) deployments, which use the organization's own model provider. Claude Desktop v5.11492.0 (2026-11-12) changed it: most Cowork and Chat sessions that it copies from that version on continue at the user's first message, with no "Continue this conversation?" prompt.

Two groups still ask: Code sessions, and sessions that earlier versions of the app copied. Kenji tells users that for most newly copied Chat and Cowork sessions they simply send a message, and that the prompt is expected on Code sessions and older copies.